A team writing in Go, Java, C#, PHP, Ruby, Python, or TypeScript can call the Claude API through a library for its own language. Rust developers have that option too, with the condition that the Rust library is in beta. These eight language libraries are known as the Claude API client SDKs.